During a live webinar rehearsal, a producer insists that one guest's camera is on while the screen shows nothing, and the engineer beside her wants a quick snapshot of who is sending what. The Zoom plugin's debugging tips for the Zoom Video SDK on the web offer two checks.

`client.getAllUser()` returns each participant's `userId`, `displayName`, `bVideoOn`, `muted` and `audio`, which fit neatly in a table:

```javascript
const users = client.getAllUser();
console.table(users.map(u => ({
  userId: u.userId,
  name: u.displayName,
  videoOn: u.bVideoOn,
  muted: u.muted,
  audio: u.audio
})));
```

The media stream reports its own state too:

```javascript
console.log('Active camera:', stream.getActiveCamera());
console.log('Active mic:', stream.getActiveMicrophone());
console.log('Capturing video:', stream.isCapturingVideo());
console.log('Audio muted:', stream.isAudioMuted());
console.log('HD supported:', stream.isSupportHDVideo());
console.log('Max quality:', stream.getVideoMaxQuality());
```